# Worked example: a long turn on `claude-opus-5-6` with Resumable Messages

A team generates long reports through the Claude API with `claude-opus-5-6` and enables Resumable Messages, a beta feature, by sending the header `resumption-2026-10-08`. From then on, its handler follows the Resumable Messages rules, which replace the steps other features give for the same stop.

**The model check.** `claude-opus-5-6` is supported. The other supported models are `claude-opus-5-5`, `claude-opus-5`, `claude-opus-4-8`, `claude-sonnet-5-6`, `claude-sonnet-5-5`, `claude-sonnet-5`, `claude-haiku-5-5`, `claude-fable-5-2`, `claude-fable-5-1`, `claude-fable-5`, `claude-mythos-5-2`, `claude-mythos-5-1`, and `claude-mythos-5`.

**The stop.** One request reaches the server timeout, the limit on how long the API works on a request. The response is a 200 with `stop_reason: "server_timeout"`, a result that sometimes comes before the limit. A `timeout_error` would have appeared only with no new output or no clean way to stop.

**The resumption.** This response includes a resumption token, returned at 09:00 on Monday. The team resumes as it would after `max_tokens` and has until 09:00 on Tuesday, 24 hours later. An `available_on_other_model` token would have lasted 5 minutes.

**A later change.** The team considers adding an output format to new requests. Such requests can pause only directly after a server tool call or result. That restriction also covers strict tools, models that can't continue an incomplete block, and some requests with `stop_sequences`.

**The fallback branch.** The handler never assumes a token. Compaction requests get none, nor do responses whose resuming request wouldn't fit the request size limit or context window. Short responses and other conditions can also leave it absent.